The `version` field of a Skill entry in the Claude Messages API `container` parameter can pin a custom Agent Skill to one specific version. Pinning is the recommended strategy for production, because later updates to the Skill then never change deployed behavior. In Python, the `container` value looks like this:

```python
container = {
    "skills": [
        {
            "type": "custom",
            "skill_id": "skill_01AbCdEfGhIjKlMnOpQrStUv",
            "version": "skver_01AbCdEfGhIjKlMnOpQrStUv",
        }
    ]
}
```